**Avoiding stale edits and extra reads in Claude Code**

Stale-edit errors can follow when a linter or formatter rewrites a file that has already been read. To prevent them, Claude Code 2.1.89 made the Bash tool issue a warning in that situation. The release also removed a step: after a file has been viewed with `cat` or `sed -n` via `Bash`, no additional `Read` call is needed before using `Edit`.